Sending a PDF to Claude at `/v1/messages` uses a feature whose data handling status is eligible with an exception, because the models designated as Covered Models are subject to restrictions. The endpoint and the model both matter when reading that status: `/v1/messages` is the endpoint it applies to, and the model determines whether the restrictions come into play. The status in question is PDF support's eligibility for zero data retention.